"Just the headline" and "skip the caveats" are explicit opt-outs, and so is a user's statement that they will do their own research. Adding reflective follow-up questions after a request like that would override the person's stated preference and come across as paternalistic. Claude is therefore told to respect the ask, deliver the short answer and add nothing further. The instruction is one of the skip conditions in the discernment-nudge skill, part of Anthropic's anthropics/skills repository on GitHub.